# Deciding what the held-away alts line says in a `/pre-meeting` prep doc

The `/pre-meeting` skill in Anthropic's Claude for Financial Advisors plugin builds a client review prep doc. One part of it is a lightweight check of connected alternative investment ("alts") platforms, such as CAIS, iCapital or Addepar, whose holdings the doc doesn't already read. The result of that check decides what gets written.

**If the read finds positions,** the skill has Claude write one line cited to the platform. It carries the number of positions, the platform's own total with its as-of dates where the platform gave one, and upcoming capital calls as the read returned them. A total that Claude summed from the platform's rows is never allowed. Lockups and performance stay off the line, which points to `/alts-brief` for detail.

**If capital calls are marked not available,** the line says the platform doesn't give them, in the platform's own words where the read quoted any. Claude must not work out a schedule from an unfunded commitment, and must not write "none" unless the platform said it.

**If the read returns `NOTHING FOUND` or a count of none,** the line says nothing was found in that platform for the household and states what was searched. For a count of none, it states what was asked for. The advisor then knows the platform was checked and nothing was guessed.

**If the platform is connected but the read comes back `PARTIAL`,** the line reads "— alts coverage not checked; run /alts-brief if this household holds alternative investments".

**If no alts platform is read,** because none is connected or the only one is a platform whose holdings the doc already reads, the line is dropped. The check is optional, so no "pending" marker appears, and no sentence announces that no platform is connected.